**One observed outcome doesn't predict the next**

A developer changes the system prompt before a Claude Sonnet 5.5 thinking block, sends the request to the Claude API, and sees no error. That gives no guarantee for subsequent requests, and an observed 400 error gives none either. Code for this model, and for Claude Fable 5.1, Claude Opus 5.5, and Claude Haiku 5.5, should be ready for either. One consistent result comes from append-only code, which never changes earlier content, or from setting `prefix_mismatch_behavior` (beta header `thinking-binding-controls-2026-08-01`). A test of which case a failed prefix check gets covers only the request tested.